**Monday and Friday Presets Compared**

Two scheduled presets come with the business-pulse skill in Anthropic's Small Business plugin, which guides Claude in writing a report (the pulse) for a business owner. Both run on the same skill, and the framing is what separates them.

| | Monday | Friday |
|---|---|---|
| Timing | Start of week | End of week |
| Shape | Full pulse, forward-looking | Recap |
| Covers | What's coming, what needs attention | What moved, what closed, what slipped |
| Leads with | The week's commitments and the single most important thing to act on | What actually happened against what was expected |

The skill insists that the two are "genuinely different documents" despite their shared origin. It states the failure case directly: "A Friday recap that reads like a Monday brief is a Monday brief sent on the wrong day."

Separately from the presets, the skill gives placement guidance for commerce businesses on Shopify. Orders left unfulfilled past their promised window belong near the top of the pulse, and the skill rates unfulfilled orders past SLA (service-level agreement) as the most actionable item the pulse contains. The reasoning is that they are time-sensitive, that they turn into complaints, and that nothing else in the report surfaces them.

There is also a limit on how Claude proposes a schedule. A cadence is offered one time, and the moment for that offer is after a pulse that the owner found useful. The skill's instruction on repeating the offer is short: "Don't ask twice."